**The `monitors` manifest key for Claude Code plugins**

`monitors` is a top-level key in a Claude Code plugin's manifest, introduced in version 2.1.105 (April 13, 2026). It gave plugins support for background monitors. Monitors declared under this key armed themselves automatically, either when a session started or when a skill was invoked.